**Q: I'm new to Claude Code plugins and copying the enterprise-devops sample from Anthropic's plugin-dev plugin. I figure commands, agents and the rest all go inside `.claude-plugin/` next to the manifest. Correct?**

That isn't how the sample is arranged. In the advanced example of the plugin-structure skill (plugin-dev plugin, repository anthropics/claude-plugins-official), the `.claude-plugin/` folder holds only the manifest, at `.claude-plugin/plugin.json`. Everything else sits at the plugin root, meaning the top-level `enterprise-devops/` folder. The directories there are `commands/`, `agents/`, `skills/`, `hooks/`, `servers/`, `lib/` and `config/`, and the MCP configuration file `.mcp.json` is also at that level. So the build command lives at `enterprise-devops/commands/ci/build.md`, beside `.claude-plugin/` rather than inside it.